**Skip rule in the tool runner: scoped to one toolset**

The tool runner's skip rule decides which calls are dropped after a tool call fails. When a request to Claude includes both the browser toolset and the computer toolset (beta classes in the Python and TypeScript SDKs), the rule is scoped per toolset. Only the later calls in that turn that target the toolset that failed are skipped. A failed computer call therefore leaves the same turn's browser calls in place.